**Haiku tops out at 200K context, as far as I remember. Do I have to leave the Haiku family for longer documents?**

The 200K figure belongs to Claude Haiku 4.5, which also caps output at 64K tokens. Claude Haiku 5.5 is larger on both counts: its context window is 1M tokens and its max output is 128K tokens. It is Active on the Claude API under the alias (short model ID) `claude-haiku-5-5`, so you can stay within the Haiku family. The Models API reports the live values. Here is the Python SDK call, with `client` as your API client:

```python
m = client.models.retrieve("claude-haiku-5-5")
m.max_input_tokens   # context window (int)
m.max_tokens         # max output tokens (int)
```